**Our Claude for Government machines run Claude Desktop as well as the Claude Code CLI. After I deploy Claude Code's managed settings, does Desktop's policy still count?**

Include `parentSettingsBehavior` in those managed settings so that it does:

```json
"parentSettingsBehavior": "merge"
```

The key is meant for devices that also run Claude Desktop. Where Claude Code's managed settings govern Claude Desktop's sessions, `"merge"` layers the policy that Claude Desktop supplies underneath the managed settings. That policy includes Code's sandbox. If you leave the key out, Claude Code can ignore the policy coming from Claude Desktop.

It is a top-level key, placed beside the required `forceLoginMethod`, `forceLoginGatewayUrl`, and `env`. Claude Code is in early access in Claude for Government.